**Postmortem: `400` errors after adding memory stores to an agent service**

*Background.* Our service called Claude Managed Agents, a beta on the Claude API, through raw HTTP. In raw requests a beta is enabled by adding `anthropic-beta` with the exact documented name next to `Authorization: Bearer YOUR_API_KEY`, `anthropic-version: 2026-10-21` and `content-type: application/json`. A shared helper attached `managed-agents-2026-04-01` to every request.

*What happened.* An engineer added calls to `/v1/memory_stores` and appended the memory beta to the helper's default, producing this header:

```http
anthropic-beta: managed-agents-2026-04-01,agent-memory-2026-07-22
```

Each memory store request came back with a `400` error.

*Cause.* Endpoint-specific beta headers for the same endpoint can't always be combined. On Claude API memory store endpoints, `agent-memory-2026-07-22` takes the place of `managed-agents-2026-04-01`, and a request carrying both is rejected.

*Fix.* The helper now selects the header by path, since each of these beta APIs needs its own header on every request:

- `/v1/agents`, `/v1/sessions` and `/v1/environments` get `managed-agents-2026-04-01`.
- `/v1/tunnels`, the MCP tunnels API, gets `mcp-tunnels-2026-06-22`.
- `/v1/memory_stores` and its sub-resources get `agent-memory-2026-07-22`.

*Known limit.* The last rule is for the Claude API. Memory store endpoints on Claude Managed Agents for Amazon Bedrock take `managed-agents-2026-04-01` instead, so the helper would need a different mapping there.

*Follow-up.* We plan to replace the helper with a Claude client SDK. Its beta namespace picks the right header for each endpoint without our involvement. The namespace is `client.beta`, written `client.Beta` in C# and Go, `client.beta()` in Java and Rust, and `$client->beta` in PHP.